A person who wants to see or delete what Anthropic collected from their research interview can read Anthropic's Privacy Policy or contact Anthropic to learn how. Rights such as access and deletion may apply, depending on where the person lives. The information involved is called Study Participation Data: interview responses, related metadata, and account data from Anthropic Interviewer, the survey tool on consumer Claude products, for sessions finished on September 29, 2026 or later.